To fetch the stored files of one specific version of a Plugin, unchanged, a caller uses the organization Plugins API on the Claude platform. The response is that version's `.zip` archive as it was stored. Downloads of Plugins held in members' personal plugin marketplaces can show up as records on the Compliance API activity feed. The operation is called Download Plugin Version Archive, and it is a GET request to this path:

```
GET /v1/organizations/plugins/{plugin_id}/versions/{version}/content
```